**Changing how a request runs without changing its retention status**

Adjusting residency, effort, speed or mid-conversation instructions leaves a Claude Messages API request eligible for both zero data retention (ZDR) and HIPAA readiness. Faster inference stays on the usual endpoint, and ZDR holds at either speed setting. System messages inserted partway through a conversation flow through standard inference and aren't stored once the response returns. The fields behind these adjustments are `inference_geo` for data residency, `effort`, `speed: "fast"` for fast mode, and `role: "system"` for mid-conversation system messages.